Claude for Education is an Anthropic offering that universities use. At a university, the setup work belongs to people who hold an Owner or Admin role, and Anthropic addresses its getting-started guidance for the product to those two roles. Getting started and everyday use are covered as separate topics in the Claude Help Center: one article is written for Owners and Admins, and another covers using Claude for Education at the university.